A dynamic workflow in Claude Managed Agents (beta) is written by the agent to split work into phases and threads. When reviewing one, look for a phase that depends on a list that can be empty. Look also for values that one phase returns and no later phase uses or checks. The prompts that the workflow writes for its agents need a read as well, to see how they define words like "passed" or "confirmed".